An app using Claude Platform Linked billing (beta) might generate a reply, count tokens or call a Models endpoint with a customer's OAuth access token, and all three work: `/v1/messages` and `/v1/chat/completions` for replies, `/v1/messages/count_tokens` for counting, and the Models endpoints. No other endpoint accepts that token. For everything outside this set, and for whatever should appear on your own bill, the credential to use is your operator service account.